**Q: What makes the claude-for-legal law-student flashcards skill decide my question isn't a hypo?**

The skill includes a real-matter check, which tells Claude to stop if a student's question sounds like a real situation rather than a hypothetical. Its examples include the student's lease, their parking ticket, their family's business or a friend's arrest.

It lists the signals to watch for:

- real names, real addresses or real dates
- specific dollar amounts
- phrases like "my landlord/boss/parent/friend"
- phrases like "I got a ticket/letter/notice"
- deadlines measured in days

Any one of these is a trigger, so several do not have to appear together. The skill is part of the law-student plugin in Anthropic's anthropics/claude-for-legal repository.